**Q: Someone on my team says tools simply don't work in Claude's batch mode, so we ruled it out. True?**

That's too broad. Most Messages API features work in the Message Batches API, and tools, vision and caching are among them. In the Java SDK, the per-request builder `BatchCreateParams.Request.Params.builder()` has `.addTool()` just like the regular one.

The exception is async tools. A request in a batch can't use the wait tool, and it can't include `status` on a `tool_result` block. Go through your requests with those two items in mind: one that only defines ordinary tools can be batched, while one that depends on the wait tool or on a `tool_result` carrying `status` cannot.